The Growth Rate entry of `calculation-standards.md`, the calculation reference in the Pitch Agent plugin's pitch-deck skill (Anthropic's anthropics/financial-services repository), holds two formulas. The first measures year-over-year (YoY) growth as a percentage of the prior year. The second derives the compound annual growth rate (CAGR) from a start value and an end value, where n is the number of years between them.

```
YoY Growth = (Current Year - Prior Year) ÷ Prior Year × 100
CAGR = (End Value ÷ Start Value)^(1/n) - 1
```